Claude Platform on AWS serves Create Agent, the Managed Agents beta endpoint, at `https://aws-external-anthropic.$AWS_REGION.api.aws/v1/agents`. The POST is signed with SigV4 using an AWS access key ID and secret access key. It also sends a session token in `x-amz-security-token` and the workspace in `anthropic-workspace-id`. Replace `...` with the agent's JSON body.

```bash
curl https://aws-external-anthropic.$AWS_REGION.api.aws/v1/agents \
    -H 'Content-Type: application/json' \
    -H 'anthropic-version: 2026-10-21' \
    -H 'anthropic-beta: managed-agents-2026-04-01' \
    --aws-sigv4 "aws:amz:$AWS_REGION:aws-external-anthropic" \
    --user "$AWS_ACCESS_KEY_ID:$AWS_SECRET_ACCESS_KEY" \
    -H "x-amz-security-token: $AWS_SESSION_TOKEN" \
    -H "anthropic-workspace-id: $ANTHROPIC_AWS_WORKSPACE_ID" \
    -d '...'
```